Per-organization transparency logs (beta) are part of Access Transparency on Claude Platform. Each one is an append-only, cryptographically signed Merkle tree, and each organization with Access Transparency enabled has its own. The log is identified by a fixed string called its origin:

```
axt.anthropic.com/<your organization UUID>
```

The origin stays the same for the life of the organization. Every `anthropic_access` and `cmek_preserve` event recorded for the organization after the log was created gets appended to it.